**The agent I'm building on Claude Managed Agents only refactors code in our repo and has no reason to browse. How do I keep it off the internet tools in Ruby?**

List both web tools as disabled in the `configs` array of the `agent_toolset_20260401` entry, which you pass as `tools:` to `client.beta.agents.create`:

```ruby
tools = [{
  type: "agent_toolset_20260401",
  configs: [
    {name: "web_fetch", enabled: false},
    {name: "web_search", enabled: false}
  ]
}]
```

For a refactoring job that is the right setting. Change `enabled` to `true` on `web_fetch` or `web_search` only when the job, as it was described, needs the web. A general-purpose or open-ended job keeps both off too. If you build such an agent for someone else, tell them how to switch the tools on.